`AnthropicGoogleCloud`, the Anthropic Python SDK client for Claude Models on Google Cloud (Anthropic managed), takes first-party model strings. The value passed as `model` is the same identifier that the standard `Anthropic` client accepts, so `claude-haiku-5-5` is written identically in both. With `client` as an `AnthropicGoogleCloud` instance, a request looks like this:

```python
message = client.messages.create(
    model="claude-haiku-5-5",
    max_tokens=1024,
    messages=[{"role": "user", "content": "Hello!"}],
)
```